**Finding the right path for a server behind an MCP tunnel**

Whether the URL ends in `/mcp`, `/` or something custom is up to the Model Context Protocol (MCP) server you run. With MCP tunnels on Claude Platform, in research preview, the routing proxy passes the path along unchanged, and the tunnel shapes only the host, written `<subdomain>.<your-tunnel-domain>`. Consult your server's documentation for the path it expects. The `/mcp` ending is the one served by FastMCP's `streamable-http` transport.